Kwame leads infrastructure at an online retailer and tracks in a spreadsheet which automated accounts hold which role in each workspace. The sheet has drifted, and he no longer trusts it.

The Claude API can answer the question directly. Get Service Account Workspace Member, in the beta organization API, returns a service account's membership record for a given workspace, and that record includes `workspace_role`, the role the account holds in that workspace. He calls:

```
GET /v1/organizations/workspaces/{workspace_id}/service_accounts/{service_account_id}
```

and reads the field from the response, which looks like `"workspace_role": "workspace_admin"` when the account has that role. The value applies to the workspace named in the path, so Kwame makes one call per workspace he cares about. Each call needs an OAuth access token with the `org:admin` scope, as Admin API keys are refused.